**I thought Enterprise admins had to opt in before anyone got Claude's built-in browser. Is that how it works?**

For most organizations, no. The built-in browser in the Claude desktop app starts on for Enterprise plans, unless your organization has turned it off. Team plans also have it on by default.

Opting in applies to organizations that have enabled HIPAA. There, the built-in browser remains off until an owner turns it on in **Organization settings > Capabilities**. Those organizations should read the support article "Unified Claude coverage for HIPAA customers" (https://support.claude.com/en/articles/17318731) to see whether their configuration includes the built-in browser.